**How to update mods, skills and subagents for Claude Code 2.1.296 and 2.1.299**

These steps are for authors of Claude Code extensions: mods (which supply hooks and can draw interface elements such as Box and Text), skills, custom slash commands and subagents.

1. **Filter `turn.start` events.** From 2.1.299 this mod hook hears subagents' and teammates' turns as well as the main loop's. Check `e.agentId`, which is absent on the main loop.
2. **Revise exact-tree assertions.** In `claude plugin test`, each mod's Box or Text root in a `ui.render` tree now carries `part: { plugin }` naming the mod, and an exact-tree assertion must include it.
3. **Answer `$` calls promptly.** The test command fails a call to a mod's served `$` method that has not answered within ten seconds, as a session does.
4. **Recheck prompt hooks.** `UserPromptSubmit` hooks now run before a skill or custom slash command expands, so blocking the prompt also stops its embedded shell commands. A `UserPromptSubmit` hook in a skill's own front matter first runs on the prompt after the one that invokes the skill.
5. **Rename anything that disappeared.** Version 2.1.299 does not offer a skill or command whose file or folder name has `<`, `>`, or hidden, direction-changing or blank-like characters until it is renamed, and it ignores such a `name:`.
6. **Tune subagents.** Since 2.1.296, `autoCompactWindow` in subagent frontmatter or an `--agents` definition lets a subagent auto-compact earlier than the main conversation's window. The variable `CLAUDE_CODE_WORKFLOW_SUBAGENT_MODEL` runs every workflow agent on one model while other subagents keep theirs.